**The "Invalid signature" error on a Zoom Team Chat webhook**

"Invalid signature" is an entry in the troubleshooting table of the chatbot setup example in the partner-built Zoom plugin (Anthropic's knowledge-work-plugins repository). Its fix is to verify that the `ZOOM_VERIFICATION_TOKEN` environment variable matches the value in Zoom Marketplace. The example's Team Chat bot uses that token as the HMAC key when it computes the hash to compare with the webhook's signature header:

```javascript
const hash = crypto
  .createHmac('sha256', process.env.ZOOM_VERIFICATION_TOKEN)
  .update(message)
  .digest('hex');

if (signature !== `v0=${hash}`) {
  throw new Error('Invalid webhook signature');
}
```